**`fallbacks` on Claude Fable 5.2: off until requested**

`fallbacks` is the beta Messages API parameter that names a second model to take over when Claude Fable 5.2 declines a request on policy grounds. The API re-runs that same request on the fallback model inside the original call. Nothing of this happens unless the request carries both the parameter and its `anthropic-beta` header, and a declined request without them simply stops. Including both by default is the recommended practice. The Batches API rejects the parameter, and Amazon Bedrock, Vertex AI and Microsoft Foundry do not offer it.